# Three ceilings in Claude Sonnet 5.6

An application built on the Claude API can reach several kinds of limits. Claude Sonnet 5.6 treats three of them differently from some earlier models.

**Output in batch requests.** The `max_tokens` parameter (`maxTokens` in Java and PHP, `MaxTokens` in C# and Go) has a ceiling of 128,000 in batch requests to Claude Sonnet 5.6. Extended batch output isn't available for this model, and sending the `output-300k-2026-03-24` beta header leaves the ceiling where it is. Output longer than that has to be divided among several requests. Going over the limit doesn't block submission: the batch is created, and every request above 128,000 comes back with an `errored` result. Code migrating from Claude Sonnet 5.5, Claude Sonnet 5, Claude Sonnet 4.6 or Claude Haiku 5.5 should be checked for this.

**Strict tools per request.** A strict tool is one marked `strict: true`. This ceiling went up. Claude 5.5 and earlier models allow 20 strict tools in a request, while Claude Sonnet 5.6 allows 256. The limits on optional parameters and union-type parameters don't apply to Claude Sonnet 5.6 either. These are complexity limits only, and the other JSON Schema limitations for structured outputs and strict tools remain in force.

**The context window.** When a response fills the context window, Claude Sonnet 5.6 ends it with the stop reason `model_context_window_exceeded`. A stop reason is the value that explains why a response ended. Code that was written for Claude Sonnet 4 needs this value added wherever it branches on stop reasons.

| Ceiling | Claude Sonnet 5.6 |
|---|---|
| Batch `max_tokens` | 128,000 or less |
| Strict tools in one request | 256 |
| Full context window | Stops with `model_context_window_exceeded` |